**I assumed `display: "updates"` was generally available on the Claude Messages API. Can I leave off the beta, or send it only on the first request of my agent loop?**

Neither. The display setting for progress updates, the short notes that Claude writes between tool calls, is in beta. Send the `thinking-display-updates-2026-08-18` beta with each request, which includes the later turns of a tool-use loop. In the Python SDK, call `client.beta.messages.create` and list the beta in `betas`:

```python
response = client.beta.messages.create(
    model="claude-opus-5-5",
    max_tokens=16000,
    thinking={"type": "adaptive", "display": "updates"},
    betas=["thinking-display-updates-2026-08-18"],
    messages=messages,
)
```

Here `messages` is your conversation so far; add your `tools` as well. On Amazon Bedrock (bedrock-runtime), the beta goes in the `anthropic_beta` array of the request body.